`/celigo-review-config` is a slash command in the Celigo plugin, listed in the Claude marketplace. It reviews a Celigo resource config that the user pastes in and flags issues against best practices. The resource types named for review are a flow, an export, an import, a connection and a mapping.

```
/celigo-review-config
```